The INC-2031 fixture, a fictional incident thread in the On-Call Kit (anthropics/oncall-kit on GitHub), shows an investigation of a continuous integration (CI) incident in order. The responder, Priya Shah, first scopes the problem by comparing failure rate by pipeline for 6 hours against the previous day:

```
sum(ci.test.failures) by (pipeline)
```

Next comes a timeline check of the releases feed and merges to `ci/` paths in the last 2 hours. Shah then reads one full failure log from the log store, not just the summary, states the root cause and the fix, and resolves the incident once metrics are back to baseline.